**A git command aimed at the main copy of the repository**

While Claude fixes a bug for Dmitri, an open-source maintainer, it issues a git command pointed at the project's main checkout. His Claude Code session is isolated in a worktree, and the command is refused:

```text
This session is isolated in the worktree /path/to/worktree, but this command runs git outside it, in the shared checkout or another worktree (/path/to/main-checkout). Refusing to run it — a worktree-isolated session's git commands must stay in its own worktree. Run the equivalent there, without that path.
```

Claude Code refuses a Bash or Monitor command that points git at the main checkout (the message's "shared checkout") or at another worktree inside the main checkout. The phrase to look for is `runs git outside it`.

Dmitri has nothing to fix, since the message tells Claude to run the equivalent command in its own worktree, without that path.